List Workspaces is an endpoint in the Claude API's beta organization API, called with `GET /v1/organizations/workspaces`. It returns an organization's Workspaces as a paginated list, so one call delivers one page of results. The Workspace objects arrive in a `data` array, accompanied by cursor fields for moving between pages. Every query parameter on the endpoint is optional, which means the bare path is a valid request.

```bash
curl https://api.anthropic.com/v1/organizations/workspaces \
    -H 'anthropic-version: 2026-10-21' \
    -H "Authorization: Bearer $ANTHROPIC_API_KEY"
```